**Our notes say an all-whitespace prompt to `claude -p` comes back as an API 400. Still true?**

Only for older versions. Before v2.1.229, Claude Code sent a whitespace-only message to the API, which rejected the request with a 400 error.

From v2.1.229, Claude Code in non-interactive mode refuses the prompt itself and sends nothing. With a blank prompt argument or piped stdin, `claude -p` exits with an error beginning `Error: Input contained only whitespace.` In a running `--input-format stream-json` or Agent SDK session, the turn ends with `Blank prompt — the message was only whitespace, so nothing was sent to the model.` and the session stays usable. Including visible text in the prompt avoids the failure.